Every morning, someone at a podcast transcription company opens the Claude Console and clicks around to confirm that nothing in the company's Anthropic setup broke overnight. The operations lead would rather have problems announce themselves.

Organization webhooks on Claude Platform do that for certain events. An organization webhook endpoint is a URL, run by the company, where Anthropic sends events about the organization. One example is an encryption key that stops working. The feature is in beta on the Claude API.

Endpoints are registered and maintained with the Admin API, under this path:

```
/v1/organizations/webhooks
```

The Claude Console can also manage endpoints, but only for some event types. A team that can't find the event type it wants in the Console should set up the endpoint through the Admin API.